A new proxy release, a scheduled rotation date and a suspicion of compromise are three events that call for action from the operator of a Claude Platform MCP tunnel, a research preview feature. Releases should be tracked so images remain current, with each image pinned by SHA-256 digest. A scheduled date means replacing two credentials, and a suspected compromise means replacing the same two right away. Those credentials are the tunnel token and the server certificate.